At one site of a multicenter trial, a research nurse hears a junior doctor on the study team call a participant's new problem serious. The lead doctor has not weighed in yet, and the nurse is unsure whether paperwork is needed and where it goes.

Section 8.3.6 (Serious Adverse Event Reporting) of the FDA clinical protocol template in Anthropic's clinical-trial-protocol skill gives the general rule. An adverse event (AE) must generally be submitted on a serious adverse event (SAE) form in either of two cases: the principal investigator (PI) or Sub-investigator considers it serious, or it meets the SAE definition in Section 8.3.2 (Definition of Serious Adverse Events). The form goes to the Data Coordinating Center (DCC) if one exists for the study. Since the junior doctor is a Sub-investigator and this trial has a DCC, the event goes to the DCC on an SAE form.